**Message thread helper: two streaming rules for callers**

The message thread helper in Anthropic's SDKs creates and continues message threads (beta), which keep a Claude conversation on the server, and it can stream a turn. Two duties remain with the calling code. First, each stream must be read to its end or closed, which frees the thread for the next turn. Second, a dropped stream is not retried by the helper: the code calls the helper's send method (`send` in Python, `Send` in Go, `send_message` in Ruby) with no messages, and the interrupted turn is sent again.